**Should we start by trusting the other organization and skip the migration?**

*I read that trusted organizations exist, and setting that up sounds easier than restructuring the scripts in our Managed Agents cloud sandbox with `limited` networking.*

Reverse the order. For Claude API calls affected by the limited-sandbox restrictions in Managed Agents (beta), moving the call out of the sandbox is the primary fix. Trusting the organization that owns the credential is what you check for a call that can't be moved.

Trust also has limits. It stops that organization's API keys and access tokens from counting as another organization's, except when the call triggers a Claude Code routine. And calls that fail with a key from any organization, such as deleting a memory store, still need to leave the sandbox.